An operations engineer at a game studio deploys self-hosted Claude Managed Agents on Kubernetes to run bug-triage agents. Out of habit, she plans to configure the session safety reviews with environment variables such as `CMA_RISK_DETECTION__RETENTION_AGE`.

On Kubernetes and on Docker Compose, risk detection settings belong in the server's settings file and not in variables. Each dot in a key stands for one level of nesting, so `risk_detection.retention_age` is a `retention_age` key inside a `risk_detection` section. When a section with that name already exists, the key is added to it. On Kubernetes, the settings sit under `config` in the existing `server` block, nested like this:

```
server:
  config:
    risk_detection:
      retention_age: 672h
    console:
      timezone: UTC
```

After editing the file, she needs to apply the change. Setting a retention value starts deletion of older reviews, which can't be undone.